**Q: Autocomplete on `anthropic.BetaAgentNewParamsToolUnion` shows me a bunch of `Of...` fields. Which do I pick to give my Managed Agent the tools from an MCP server, and does the URL go in there too?**

Pick `OfMCPToolset`. In the Go SDK, that variant of the union adds an MCP server's tools to a Claude Managed Agent (beta). Its value is a pointer to `anthropic.BetaManagedAgentsMCPToolsetParams`, so remember the `&`:

```go
Tools: []anthropic.BetaAgentNewParamsToolUnion{
    {
        OfMCPToolset: &anthropic.BetaManagedAgentsMCPToolsetParams{
            MCPServerName: "github",
        },
    },
},
```

The URL is not repeated here. `MCPServerName` points at the server by name, and the address stays where the server is declared, in the `MCPServers` field of the same `anthropic.BetaAgentNewParams`. For the entry above, that declaration has `Name: "github"` alongside its `URL`.